A call awaiting your answer in a Claude Managed Agents session with async tools can be closed before you respond if the session reaches its budget cap. One way this happens involves long-running MCP calls. If nothing else runs on the thread, the server cancels them and ends the scripts that made them, and every open call of those scripts closes too. The long-running calls covered by this rule are MCP Tasks, part of the Managed Agents beta.